**20 to 50 real tasks as a starting suite**

Between 20 and 50 real tasks from recent work, each paired with its expected or accepted outcome, make up the raw material for regression-testing a coding agent. A platform engineer gathers them, and every task becomes a prompt plus acceptance checks such as passing tests, clean lint, unchanged behavior and a followed policy. Running them takes CI able to invoke Claude Code non-interactively and an API key budgeted for the runs, on top of a CLAUDE.md file and a feedback loop for Claude's self-verification. This is the continuous evals play in Anthropic's AI-native SDLC playbook (August 21, 2026).